**Q: How much should I trust what `prefix_diff.py` prints beside a `MISMATCH`? I want to route tickets by it.**

Route by it provisionally. The script compares consecutive Claude API requests for edits that break preserved thinking, the history check on models such as Claude Fable 5.2. A `MISMATCH` brings a verdict in the API's vocabulary:

```text
kind=system_changed; pattern=system_rerendered; sections=system; changed_validated=system.0
```

An attribution line accompanies it and names the site of the edit and the first changed character. The `pattern` value is the script's guess, phrased in the API's words. When the API's own header reports something different, the header is the authority. Be careful what goes into tickets: attribution lines quote the changed content, so the output is not safe to share.